**One unsupported setting locks the whole Claude Tag entry**

Even a small edit, such as changing the methods of an allow rule, fails when that rule includes something the Claude Tag API is unable to set itself. It might be an approval requirement, an extra condition on the request, or a priority that belongs to the rule, among other possibilities. The beta API, offered only to Claude Enterprise organizations, doesn't lock just the unsupported setting. It treats the entire domain entry in the Bundle as a read-only entry and returns it with `read_only` equal to `true`.